The self-hosted sandbox option of Claude Managed Agents (beta) covers two organizational needs. One is access to internal services that aren't publicly routable: bash, the file tools, and any custom tools served by your worker all execute inside your network. The other is operating under your organization's own compliance and audit controls, which works because you configure, log, and audit the hosts where tools run.